**Retention keys to remove before turning off the bootstrap server**

Copying every central setting into a temporary Windows profile seems thorough to Viktor, a desktop administrator who is restoring Claude Desktop while its bootstrap server (the HTTPS endpoint that returns each user's configuration) is down. His list includes how long sessions are kept.

Those values must stay out. Before setting `bootstrapEnabled` to `false`, he removes these keys, including values that the profile had before the outage:

* `chatSessionRetentionDays`
* `taskSessionRetentionDays` (earlier name `coworkSessionRetentionDays`)
* `codeSessionRetentionDays`

On Windows he also deletes them from the registry, because Windows keeps values that a `.reg` file leaves out.

With a period in the profile, the app can delete idle sessions minutes after the restart, including sessions that the server's settings keep, for example under a legal hold. Deleted sessions can't be recovered. The server's retention periods apply again when the app uses the server.